Two teams that need separate access to their Skills on Google Cloud should be given separate Google Cloud projects. Splitting them into two workspaces inside one project would not do it, because an IAM role reaches all of the project's workspaces and the ability to read, use or manage Skills follows that role. A Skill still lives in a single workspace. This is how Agent Skills, reusable instruction packages for Claude, are scoped on Claude Models on Google Cloud (Anthropic managed).